Returning a tool's output to a Claude Managed Agents (beta) session needs two values from the `agent.custom_tool_use` event that requested it. `event.input` supplies the arguments, which Python can unpack straight into your function, and `event.id` goes into `custom_tool_use_id` on the reply. The reply travels through `client.beta.sessions.events.send` as an event of type `user.custom_tool_result`:

```python
def get_weather(city: str) -> str:
    return f"{city}: 18°C, clear"

result = get_weather(**event.input)
reply = {
    "type": "user.custom_tool_result",
    "custom_tool_use_id": event.id,
    "content": [{"type": "text", "text": result}],
}
client.beta.sessions.events.send(session.id, events=[reply])
```